To tune a skill or a tool description in a single agent loop, Anthropic's single-agent-loop-kit iterates on it against the eval that scores the system. Step 5 of the kit, Upkeep, advises handing over a single target at a time when doing so. The command it names for this iterative tuning is:

```
/claude-api hillclimb
```